# Five mistaken assumptions about securing Managed Agents

Each belief below sounds reasonable and leaves a gap in a Claude Managed Agents (beta) deployment.

**"A Claude API key is harmless once it is in a vault."** A vault stores secrets for sessions, but code in the sandbox can still make requests with them. A vaulted Claude API key or access token lets that code do anything the credential permits, including deleting sessions or using the web tools, outside the agent's approvals, budget, and tool settings. A `limited` environment permits these calls only when `allowed_hosts` lets the sandbox reach `api.anthropic.com`. The agent should not receive such a credential at all.

**"The agent can trade a stored secret for a token by itself."** The token would arrive in the sandbox unredacted. Have your application obtain third-party tokens and put them in the vault.

**"Only the workload that created a vault can use it."** Access follows the workspace: whoever can start sessions there can reference its vaults. Workloads with different trust levels need separate workspaces, and each workload should be limited to one, by a Workload Identity Federation rule enabled only in it where possible and by a workspace-scoped API key otherwise. Federation supplies short-lived Claude API access tokens in place of a long-lived key.

**"An allowlist on `web_search` keeps the query private."** The `allowed_domains` list filters where results come from. Results carry page text, so the list decides whose text the agent reads. The query itself still goes to the search provider.

**"Adding a site to `blocked_domains` keeps its content out."** The entry stops that host and its subdomains and nothing else. Mirrors, caches, web archives, and related domains can deliver the same material. For security, name trusted hosts in `allowed_domains`.